Six skills for LinkedIn advertising ship together in one Claude marketplace plugin: `linkedin-wasted-spend`, `linkedin-results-recap`, `linkedin-lead-gen-forms`, `linkedin-conversion-tracking-check`, `linkedin-campaign-build` and `linkedin-account-audit`. Alongside them comes a connector called Paidsync, whose connection goes to `mcp.paidsync.ai`. The plugin that includes this connector and these six skills is LinkedIn Ads Skills by PaidSync.ai.